Google Cloud Marketplace is where a subscription to Claude Models on Google Cloud (Anthropic managed) begins and where it's managed afterward. You find the offering's listing at https://console.cloud.google.com/marketplace, click **Subscribe**, and complete the purchase flow. Later, you manage the subscription and billing in Marketplace too. When a billing issue needs help from a support team, contact Google Cloud Support (https://cloud.google.com/support). Anthropic Support handles Claude itself, including models, API errors, and rate limits.